After a user's bug report, support engineer Farah found the faulty lines in the Anthropic SDK for Python and patched them in minutes. Before opening the pull request she asks what a reviewer will say is missing.

Three items in `REVIEW.md` of anthropics/anthropic-sdk-python apply, each reported as Important. The first is a fix made to one copy of logic that exists more than once, so Farah should search for other copies and fix them too. The second is a behavior change with no test that fails before it and passes after, so her patch needs such a test.

The third matters if she wrote out a list by hand. A hand-written list of fields, variants or names that generated code also carries is reported when a missed member would cause a bug and no tripwire test exists to catch it.